**Q: I've done IP research for years and I'm curious about the IP Author plugin for Claude. My impression is that it offers structured research workflows, freedom-to-operate included, beyond plain searching. Is that right?**

Yes. IP Author, a patent search and analysis plugin in the Claude marketplace, runs guided workflows for five kinds of research: prior art, freedom to operate, patent landscapes, evidence of use, and SEP essentiality (SEP stands for standard-essential patent). Its tool list has names that correspond to these areas: `prior_art_search`, `freedom_to_operate`, `landscape`, `evidence_of_use` and `sep_analysis`. One caution from IP Author's listing applies to all five workflows: the results support research, they are not legal opinions, and they should go to qualified counsel for review.